To keep a Claude project's chats, project knowledge, and artifacts out of reach of the rest of an organization, a user on a Team or Enterprise plan makes the project private. By default, nobody but the creator can then access it, and other members get in only through an explicit invitation. The option that produces this result is labeled "Only people invited."